**Q: Our PHP integration still treats the Files and Skills APIs as beta. Is that out of date?**

Yes. Version 0.43.0 of the Anthropic PHP SDK (`anthropics/anthropic-sdk-php`), released on 2026-08-20, marked both the Files API and the Skills API as generally available (GA). That release also added a computer use toolset and a browser use toolset, along with tool configuration for Managed Agents toolsets.

If your code still calls the beta services, check one later change. In 0.45.0 (2026-08-31), `$client->beta->files` and `$client->beta->skills` stopped sending the `files-api-2025-04-14` and `skills-2025-10-02` headers and began returning the same shapes as `$client->files` and `$client->skills`, as `Anthropic\Beta\…` classes. Raw HTTP requests that still sent those headers kept receiving the beta shapes.